**Claimed items that nobody acknowledged**

Work items in a self-hosted Claude Managed Agents (beta) queue can end up claimed yet never acknowledged. The work poller in the Python, TypeScript and Go SDKs (`work.poller()`, `new WorkPoller()`, `environments.NewWorkPoller()`) can take such items back. Decide how many milliseconds a claim may go unacknowledged, and items that pass that age without acknowledgment are reclaimed. Put the number in `reclaim_older_than_ms` (TypeScript: `reclaimOlderThanMs`; Go: `ReclaimOlderThanMs`).